The sample Q4 report that Claude Haiku 5.5 wrote about Apple's earnings ends abruptly at "**Q4 FY23 vs. Q4 FY22 (Three Months", at the opening of the Gross Margin Analysis in section 6. It never reaches the gross margin numbers or the 3–5 sentence summary of net sales drivers that the prompt called for. That truncated report appears in the Claude Cookbook recipe "Using Haiku as a sub-agent", whose Python extraction call caps output with `max_tokens=2048`:

```python
response = client.messages.create(model="claude-haiku-5-5", max_tokens=2048, messages=messages)
```